Continuing after Claude ends its turn takes two steps when async tool calls are still running on the Claude Messages API. First, the application waits until one of the running calls has a result to send. Claude did not call the `wait` tool, so no wait call needs an answer. Second, the application sends a `user` message holding the late results, which are `tool_result` blocks with the `tool_use_id` of the earlier calls:

```json
{
  "role": "user",
  "content": [
    {"type": "tool_result", "tool_use_id": "toolu_01", "content": "Job 12 has finished."}
  ]
}
```

Claude may respond with tool calls or end its turn once more.